In Managed Agents on Claude Platform on AWS, classifier refusals carry the status Beta, while the Messages API on that platform has them as Available. Only the status differs, because both APIs name the same nine models: Claude Fable 5.2, Claude Fable 5.1, Claude Fable 5, Claude Opus 5.6, Claude Opus 5.5, Claude Opus 5, Claude Sonnet 5.6, Claude Sonnet 5.5 and Claude Haiku 5.5. These refusals occur when a safety classifier, a check on requests and responses, declines a request.